SlickTrip, the Claude marketplace plugin that watches travel prices, has six hotel tools: `search_hotels`, `track_hotel`, `hotel_details`, `hotel_price_calendar`, `hotel_booking_options` and `add_hotel_bucket_list`. On the hotel side, SlickTrip lets users search with live prices and set an alert on a hotel stay, and it lists the sellers currently offering a stay when the user is ready to buy.